# Release ticket: move the support assistant to `claude-fable-5-2`

**Scope.** The support assistant is a Python service that calls the Claude API and builds each request itself. It currently runs on Claude Fable 5.1.

**Change.** One assignment in the configuration module is replaced:

```python
model = "claude-fable-5-1"  # Before
model = "claude-fable-5-2"  # After
```

**Known risk.** To keep long chats short, the service deletes old messages from the front of `messages`, and it rewrites the `system` prompt when a customer changes topic. Both habits collide with the API's prefix check, which verifies that nothing ahead of a thinking block (`system`, `tools` or an earlier message) differs from when the model produced that block. With Claude Fable 5.2, failing that check means a 400 error whose message says `The block is bound to a different conversation`.

**Acceptance criteria.**

- The prefix check test in the Claude Fable 5.2 and Claude Mythos 5.2 migration guide has been run against the service, because our own code constructs the `messages` array.
- `system` and `tools` remain identical from the first turn of a conversation to the last.
- Messages are only added. None is changed, reordered or removed.
- Every assistant turn is sent back exactly as the API returned it, with all blocks in their original order.
- The full eval suite has been rerun on Claude Fable 5.2, since the existing scores were measured on Claude Fable 5.1.
- That rerun includes a sweep across levels of the effort parameter, which governs thinking depth. The sweep begins at `high`, the Claude Fable 5.2 default, and the results for each level are attached to this ticket.